The `speed` parameter can sit unnoticed in code written for Claude Opus 4.6. That model can accept `speed: "fast"`, the value that requests fast mode, and still run at standard speed. Claude Opus 5.6 treats the same value differently. Wherever Claude Opus 5.6 has fast mode, requests that send it are billed at premium prices, and where fast mode isn't available, they return an error. Remove `speed` to stay at standard speed.